**Does the batch object update itself?**

*After submitting a Claude message batch from C#, can I just re-read `batch.ProcessingStatus` now and then? And what's a sensible pause between looks?*

Fetch the status again on every pass. In the Anthropic C# SDK that means calling `client.Messages.Batches.Retrieve` with the batch's ID and assigning the returned object back to your variable, so the loop condition sees the new value. Anthropic's example for the Message Batches API pauses for 60 seconds between checks, using `Task.Delay`:

```csharp
while (batch.ProcessingStatus != "ended")
{
    await Task.Delay(TimeSpan.FromSeconds(60));
    batch = await client.Messages.Batches.Retrieve(batch.ID);
}
```

The `batch =` on the last line is the part to keep: calling `Retrieve` and dropping what it returns leaves the loop testing the earlier object.